**Key hook events in Claude Code**

`PostToolUse`, `Stop`, `PostCompact` and `PermissionRequest` are the four hook events that the Claude Code team at Anthropic highlights for power users. In Claude Code, hooks are tied to lifecycle events, and these names identify the events the team singles out as key. Custom hooks can also be bundled in plugins, alongside LSPs, MCPs, skills and agents.